Changing one setting on a Claude Managed Agents (beta) agent doesn't require resending the rest. A request containing only a new `system` prompt, for instance, leaves the name, model, and tools as they were, because omitted fields are preserved. A changed configuration produces a new agent version. An archived agent can't be changed this way, since the API refuses the request. This is the behavior of the update operation, `client.beta.agents.update` in Python.